A teacher reading a differentiated Social Studies plan can learn from its footer where the standards information came from. When the Learning Commons Knowledge Graph, abbreviated KG, supplied the standard, the prescribed wording is "Standard text retrieved from the Learning Commons KG. Prerequisite and forward standard grounding reflects [state] standards vertical alignment." The note separates two origins: the standard's text comes from the graph, while the earlier and later standards rest on knowledge of the state's vertical alignment. Claude is told to append it to the teacher plan by `k12-lesson-differentiation`, a skill in Anthropic's k12-teacher-skills repository.